**No member list to edit in the Claude Console on Claude Platform on AWS**

An organization owner who looks for a place to add colleagues in the Claude Console won't have a **Members** page on Claude Platform on AWS, because access is handled in AWS IAM. Each colleague's Console user is provisioned just-in-time on their first sign-in from the AWS Console. To confirm that the Console is scoped to the Claude Platform on AWS organization, look at the sidebar's bottom-left corner for **Account managed by AWS**.